Staff turnover keeps Diego busy at a university's events office. When a colleague joins, they need editing rights on the department's online events, and when someone leaves, those rights must come off. Diego would like a script for this and expects to need a delete permission for removals.

Removal does not have its own delete scope here. The Zoom plugin for Claude, published in anthropics/knowledge-work-plugins, lists granular OAuth scopes (the permission strings for each Zoom API endpoint) in `skills/oauth/references/granular-scopes.md`. Under Zoom Events, Co Editors, a single endpoint adds or removes event co-editors, and its scope is `zoom_events:write:coeditor`. Listing co-editors uses `zoom_events:read:list_coeditors`. Both have `:admin` variants:

```
zoom_events:write:coeditor:admin
zoom_events:read:list_coeditors:admin
```

Diego's script would use the write scope for both joins and departures, and the read scope to see who is currently a co-editor.